For an asset inventory, a film post-production house lists every container image that runs on its servers. The engineer counts three services in the Compose file that connects the render-queue server to claude.ai and enters three rows.

The list needs only two. In a Claude Enterprise MCP tunnel stack on Docker Compose, the setup component (`setup`) and the proxy (`mcp-proxy`) both run from `PROXY_IMAGE`, the `tunnel-gateway` image. What distinguishes `setup` is its `/setup` entrypoint and its profile. The tunnel client has an image of its own, `TUNNEL_CLIENT_IMAGE`. This excerpt shows the relevant keys:

```yaml
  setup:
    image: ${PROXY_IMAGE:?}
    entrypoint: ["/setup"]
    profiles: ["setup"]

  mcp-proxy:
    image: ${PROXY_IMAGE:?}

  tunnel-client:
    image: ${TUNNEL_CLIENT_IMAGE:?}
```

Both variables are defined in `.env`, so changing `PROXY_IMAGE` there changes the image for `setup` and `mcp-proxy` together.